# When a background compaction response carries no summary

**Applies to:** background (async) compaction on the Claude Messages API, in beta on select models, with the beta header `compact-2026-09-04`.

**Symptom.** A Python application sends a compaction request, which asks Claude to summarize the message history, while the conversation continues on its full history. The request finishes, but the history does not get shorter.

**Cause.** The response arrived without a compaction block. Only a `stop_reason` of `"compaction"` means that a summary was produced. Background compaction uses the same check as the regular compaction loop, so a response with no block leaves the history untouched:

```python
def swap_in(history, summary, sent):
    if summary.stop_reason == "compaction":
        history[:sent] = [{"role": "assistant", "content": summary.content}]
```

**What happens next.** The finished request is no longer pending, so the program is free to start another compaction request. In this Python SDK loop, `pending` holds the future of the background request and `sent` holds the number of messages that the request contained. Clearing `pending` after either outcome allows the new attempt:

```python
if pending is not None and pending.done():
    swap_in(history, pending.result(), sent)
    pending = None
```

**Related setup to confirm.** The feature requires `compact-2026-09-04`, passed in the Python SDK as `betas=["compact-2026-09-04"]` on `client.beta.messages.create`. Amazon Bedrock (bedrock-runtime) is reached differently: there the feature is offered through the InvokeModel API, and the beta goes in the request body.

**Thinking in later turns.** Once a summary does arrive, the turns added while it was being written are kept turns, which stay after the block. An application that returns thinking blocks to a model with preserved thinking can count on the thinking in those turns only while the conditions for kept thinking hold.